A fitness-tracker company's developer writes one-line captions for each security setting and gives amber "someone should glance at this" styling to entries with `status` `review`. The security lead objects that the admin page marks those entries Failed.

The lead is right. In the Compliance API's Security posture results, these statuses of automatic controls describe how the current value relates to the recommended one:

| `status` | Current value | `rating` |
| --- | --- | --- |
| `passed` | meets the recommendation | `passed` |
| `matches_profile` | equals it | `passed` |
| `exceeds_baseline` | is stricter | `passed` |
| `review` | is looser | `failed` |

So `review` is a failure, and the Security posture page labels it Failed. The caption should say the setting is looser than recommended, with color taken from `rating`. The similar-looking `review_due` is unrelated: it is a `state` of an attestation, meaning that its end date has come.